**Scope and version requirement of Claude Desktop controls in Organization settings**

The Claude Desktop controls in Organization settings are a beta feature that lets Enterprise plan owners manage the app without an MDM tool. They include "Auto-updates", allowed workspace folders, "Allow local MCP servers" and "Block all desktop extensions". These settings follow the account, which means they don't apply to a personal account. They also depend on the app version: Claude Desktop must be 4.29.0 or later.